An open-source maintainer, Farida, keeps her project's conventions in an `AGENTS.md` file. She is curious how Claude Code picks that file up, and she is also writing a plugin that needs a configuration option.

One example serves both interests. The built-in `agents-md` mod loads `AGENTS.md` as project instructions, and it includes a `userConfig` option. A mod is a Claude Code plugin whose JavaScript or TypeScript handlers run when events happen. This one's code is public in the `mods` directory of the anthropics/claude-code repository:

```
https://github.com/anthropics/claude-code/tree/main/mods/agents-md
```

Farida will find a complete plugin there, with its hooks module and tests. In `/plugin` the mod is named `cc-plugin-agents-md`, and it is on in every session apart from the ones that can't read `AGENTS.md`.